Unlimited MCP tool calls, meaning calls to a plugin's tools, are promised on every plan by one design plugin in the Claude marketplace, so no plan caps how many such calls can be made. The condition for using it is holding an account with the service. That plugin is Subframe, and the required account is a Subframe account.